An agency that builds menu-planning agents for restaurant groups deploys wherever each client already has an account. Its deploy script uploads packaged kitchen procedures through an API call, and the lead developer needs to know where that script carries over.

The packages are skills in Claude Managed Agents. The feature is in beta, under the header `managed-agents-2026-04-01`, on four platforms: the Claude API, Amazon Bedrock, Claude Platform on AWS, and Claude Models on Google Cloud (Anthropic managed).

Amazon Bedrock is the one that needs separate handling. Agents there get their skills from folders, and neither the Skills API nor a GitHub repository is involved, so the upload call has no role in a Bedrock deployment. Claude Platform on AWS is listed as a separate platform from Amazon Bedrock, so the developer should confirm which of the two a client means by "AWS" before picking the approach.